Gabriel manages an agency's client projects and likes to label everything. He attaches a long set of tags to a workspace, including a paragraph of notes as one value, and the request comes back with HTTP status 400.

The beta Environments API of the Claude platform answers with the error code `invalid_metadata` when the `metadata` field breaks one of its rules. Three kinds of problem trigger it: too many keys, a key or value that is too long, or a reserved key.

Gabriel does not have to guess which rule he broke, because the error message names each problem. He reads the message, then removes surplus keys, shortens any key or value flagged as too long, and renames any reserved key before resending the request.